**Verifying an MCP skill that never appeared in a listing**

MCP servers with large, generated or unenumerable catalogs may return an empty or partial `skills/list`, so a host can hold the URI of an Agent Skill that no listing ever mentioned. The URI lets the host read it, but verification and content-bound approval need the skill's metadata and file digests. Under SEP-2640, the Final Skills Extension created 2026-04-23, the host gets them by calling `skills/get` with that URI, and the server is required to respond for any skill it serves, listed or not.